The Python SDK reconnect loop for Claude Managed Agents (beta) lists history inside the `with` block, while the stream is already open and buffering. History IDs seed `seen_event_ids`. The loop passes over `event_start` and `event_delta`, because delta previews aren't enabled on this connection, skips known IDs and records new ones.

```python
with client.beta.sessions.events.stream(session.id) as stream:
    history = client.beta.sessions.events.list(session.id)
    seen_event_ids = {past_event.id for past_event in history}

    for event in stream:
        if event.type == "event_start" or event.type == "event_delta":
            continue
        if event.id in seen_event_ids:
            continue
        seen_event_ids.add(event.id)
        if event.type == "session.status_idle":
            break
```